**Decision guide: does Anthropic's Claude Cowork deployment guide address your question?**

"Deploying Claude across your organization: How Anthropic uses Cowork" is an Anthropic guide about rolling out Claude Cowork across a business function. The cases below match a reader's situation to what the guide says it offers.

**You have not begun a deployment.** One of the guide's three topics is where to start.

**You are planning a trial.** How to structure a pilot is the second topic that the guide walks through.

**Something already works and you want to extend it.** The third topic is best practices for scaling what works.

**You want examples from a particular kind of team.** Anthropic drew examples from its own finance team, legal team, sales team, and product team. A reader who works in one of those four areas will find that Anthropic's counterpart is among the contributors of examples.

**You want examples from companies other than Anthropic.** The guide also takes examples from customers. It names Jamf, Zapier, and Thomson Reuters among the customers that run Claude Cowork in production.

**You need to set aside time to read it.** The listed reading time on claude.com is 35 minutes.